A weekly report at a tabletop game master assistant claims there are no banned users, yet support knows of at least two. The script behind the report stops as soon as a page of results comes back empty.

That stopping rule is the bug. To find Claude API user profiles with open enforcement actions, which are Anthropic's restrictions and bans, the script lists profiles with both filters:

```
enforcement_status[]=restricted
enforcement_status[]=banned
```

A response might hold fewer profiles than `limit`, or none, before the list ends. The only end marker is `next_page`, so the loop should test it:

```python
def is_last_page(page: dict) -> bool:
    return page["next_page"] is None
```

This Python check works on the parsed JSON response. The filter returns a `400` if the request's `anthropic-beta` header has `user-profiles-2026-09-04` or an earlier user profiles beta, so the script must leave that beta out.